A backend developer at a museum's ticketing team has a log from his identity provider listing every token it issued. He wants to match those tokens to the moments they were presented to Anthropic, and timestamps alone are too ambiguous.

The Claude Compliance API gives him a better key. In a `platform_federated_authentication` activity, returned by `GET /v1/compliance/activities`, the `event_data.oidc_token` object describes the OIDC token that was presented. Its `jti` field holds the token's unique identifier, taken from the token's own `jti` claim. Its `claims` field is a map of the token's verified claims.

```python
event = activity.get("event_data") or {}
token = event.get("oidc_token") or {}
jti, claims = token.get("jti"), token.get("claims")
```

This Python guards against gaps because `oidc_token`, `claims` and `jti` are each optional and may be null.